**I'm new to this and building my first dashboard on Office agent traces in our OpenTelemetry collector. I'd love one panel for Excel and another for Outlook. What should I group by?**

Group by `agent.surface`. Every Office agent span includes two labels that identify which Office application and platform produced it, and they're intended as your primary dimensions for filters and dashboards.

The values of `agent.surface` are short names rather than app names: `sheet` means Excel, `doc` means Word, `slide` means PowerPoint and `mail` means Outlook. The second label, `agent.vendor`, has the value `m`, which stands for Microsoft. For your two panels, filter one on `agent.surface` equal to `sheet` and the other on `agent.surface` equal to `mail`.